# Questions and answers: the Claude Code VS Code extension after 2.1.336

These answers describe changes in Claude Code 2.1.336, released December 3, 2026.

**Why is voice dictation unavailable?**
Check whether `CLAUDE_CODE_DISABLE_NONESSENTIAL_TRAFFIC` is set. The release made dictation in VS Code unavailable for as long as that variable is set.

**A cloud session was refused. Is it related?**
It can be. With the same variable set, VS Code can refuse cloud sessions once a chat has started. Open the session on claude.ai/code instead.

**My background tasks stopped when I signed in. What happened?**
Signing in to an organization managed in Anthropic's Enterprise Admin Console restarts the open chats, and 2.1.336 made that restart go ahead without waiting for background tasks. Look for the notice, which names each task that stopped, to know what to run again.

**My organization uses an Amazon Bedrock proxy. Can I sign in with our identity provider?**
In Enterprise Admin Console organizations, yes: 2.1.336 added this to Claude Code. An admin must first register the `/gateway-sign-in/callback` address, and after that you run `/login`.

**Does "allow all edits" cover deleting?**
It does. The release reworded that answer on VS Code permission prompts so that it states plainly that deletes are allowed too. Consider this before choosing it in a workspace with files you cannot easily recover.